**Can I crank effort past `high` and still skip thinking? I want maximum polish with no reasoning delay.**

That combination isn't available on Claude Sonnet 5.5, Claude Haiku 5.5 or Claude Opus 5. Each of the three turns off thinking only at `high` effort or lower, so `high` is your ceiling on a thinking-off Messages API request. Within that range, effort still applies to the text and tool calls that the model writes.

Match the `thinking.type` value to the model as well:

- Claude Sonnet 5.5: `"between_tools"`
- Claude Haiku 5.5: `"disabled"`
- Claude Opus 5: `"disabled"`

The effort condition is the same on every platform that offers the feature, including the Claude API, Amazon Bedrock, Claude Platform on AWS, Claude Models on Google Cloud and Microsoft Foundry.